A line like `Blocked: rm commands are not allowed` in the Claude Code transcript view (`Ctrl+O`) is the message that accompanied a hook's block. Most hook events display this kind of message when a hook produces a blocking error. An empty transcript doesn't rule out a block, however, because a few events show no message at all. Two such events are `ConfigChange` and `Elicitation`.